**`--betas` in Claude Code**

The `--betas` flag names beta headers for Claude Code to include in its API requests when it runs with the `-p` flag, the mode that answers a query and then exits. It is for API key users only. The example below includes the beta header `context-1m-2025-08-07` in the requests:

```bash
claude -p "query" --betas context-1m-2025-08-07
```